# Sending the tool list on every request, not just the first

For Claude to call tools over several turns, the Rust client in the MCP (Model Context Protocol) "Build an MCP client" tutorial (2026-07-28 docs version) attaches the server's tools each time it talks to the model. Every `MessagesRequest` it builds has `model: MODEL_ANTHROPIC`, `max_tokens: MAX_TOKENS`, the `messages` history and `tools: &self.tools`. The content blocks of the reply come back to the caller without any changes. Both the first call and the follow-up calls go through one helper:

```rust
async fn request_model(&self, messages: &[Message]) -> Result<Vec<Value>>
```

That helper, `request_model`, is defined inside `impl MCPClient`.